# How to Manage an Interactive Session in Claude Code 1.0.51

These steps describe working at the Claude Code prompt as it stood at version 1.0.51, with the release that introduced each ability.

1. **Start with extra system prompt text.** Pass `--append-system-prompt` when launching. Version 1.0.51 made the flag usable in interactive mode, where it had previously worked only with `--print`/`-p`.
2. **Check your settings.** Run `/doctor`, which from 1.0.51 could help identify and fix invalid setting files.
3. **Undo typing.** Press Ctrl+_. The shortcut took three releases to settle: 1.0.33 introduced prompt input undo as Ctrl+Z and the vim `u` command, 1.0.44 moved it to Ctrl+U, and 1.0.45 moved it to Ctrl+_ to avoid breaking existing Ctrl+U behavior, matching zsh's undo shortcut.
4. **Suspend and return.** Ctrl+Z has suspended Claude Code as of 1.0.44, and running `fg` resumes it.
5. **Edit in Vim mode.** Version 1.0.48 added the c, f/F and t/T commands.
6. **Watch shell commands.** As of 1.0.48, the Bash tool showed progress messages based on the last 5 lines of command output. That release also moved shell snapshots from `/tmp` to `~/.claude` for more reliable Bash tool calls.
7. **Expect a later auto-compact warning.** Version 1.0.51 raised its threshold from 60% to 80%.
8. **Switch or share conversations.** Use `/resume`, added in 1.0.27, to switch conversations within Claude Code. Use `/export`, added in 1.0.44, to quickly export a conversation for sharing.